**What should I keep from the upload response?**

*Terse one: Anthropic Rust SDK, Files API. I send `report.pdf` up. Later, do I refer to it in a prompt by its file name, or by something that comes back?*

By something that comes back. `client.files().upload(upload).await?` takes an `Upload` value (built, for instance, with `Upload::from_path`) and returns a file object. That object's `id` field is the handle that a message content block uses to point at the uploaded file.

```rust
let upload = Upload::from_path("report.pdf").await?.content_type("application/pdf");
let file = client.files().upload(upload).await?;

let question = MessageParam::user([
    DocumentBlockParam::from_file_id(&file.id).into(),
    ContentBlockParam::text("Summarize this report."),
]);
```

The string `"report.pdf"` appears only when the upload is built. In the message to Claude, the document block is created from `&file.id`.